**Don't drop the old secret the moment it changes**

An AI security server that forgets its previous key as soon as a new one is issued can reject legitimate Inference hooks requests. In this Claude Enterprise feature, Anthropic signs its verdict requests to the server, and stragglers bearing the earlier signature may show up for roughly a minute after the change, along with requests already on their way. Checking against both secrets through the switchover keeps them from being refused. The event behind this overlap is signing secret rotation, which is itself an immediate cutover.